**Q: If I set up Claude for Financial Advisors, who ends up making the recommendation for a client, me or Claude?**

You do. Anthropic's page for Claude for Financial Advisors, its plugin for advisory practices, says plainly: "Claude does not give investment advice." The role Anthropic describes for Claude in this product is to pull the information together and draft the analysis, which then comes to you for review. In Anthropic's words, "The advice and the decision stay with you." A portfolio review produced through the plugin is therefore a draft for the advisor to assess.